An item that a member of a Claude Team or Enterprise organization made for their own use can't be marked **Required**, **Installed by default**, **Available to install**, or **Not available**. Those values can be applied to plugins from Anthropic's catalogs and to plugins owned by the organization. They belong to the availability setting in **Organization settings**, which member-created personal items lack.